**Setting a narration cadence for Claude Opus 5 agents**

During agentic work, Claude Opus 5 tends to announce what it is about to do, and its per-message output is often longer than that of prior models. Describing the cadence and shape you want tunes this narration down:

```text
Before your first tool call, say in one sentence what you're about to do. While working, give a brief update only when you find something important or change direction. When you finish, lead with the outcome: your first sentence should answer "what happened" or "what did you find," with supporting detail after it for readers who want it.
```